During a quarterly review of dependencies, Kenji, a platform engineer at a game studio, lists every external call in the studio's cleanup jobs and asks which ones might stop working. One job retires MCP tunnels by calling `POST /v1/organizations/tunnels/{tunnel_id}/archive`.

That call belongs on his migration list. It is the beta Archive Tunnel endpoint of the Claude Admin API, and it is deprecated. Its successor is `/v1/tunnels` on the Claude API, and the Admin API endpoint will be removed after a migration window.

The job keeps working during that window with the `mcp-tunnels-2026-05-19` beta header and the `org:manage_tunnels` scope. Kenji should still plan the move to `/v1/tunnels`, which uses the `anthropic-beta: mcp-tunnels-2026-06-22` header and a WIF token carrying the `workspace:manage_tunnels` scope.